**Selecting a new Content capture checkbox**

A Content capture checkbox adds one kind of content, such as Claude's responses, to the OpenTelemetry events of Cowork monitoring on Team and Enterprise plans. If the checkbox was clear when a chat or a Cowork cloud session started, selecting it later doesn't add the content there, so a new chat or session is needed. Cowork sessions that already started on a user's computer can keep the selection that they started with. The checkboxes aren't available to every organization yet.